**The new release's settings come last**

Editing the new release's files is the final step, not the first, when an identity provider for self-hosted Claude Managed Agents leaves HTTP during an upgrade from 0.17.0 or earlier. Begin by verifying that callers keep their subjects on HTTPS; if any would change, halt and consult the documentation shipped in the new archive. Next, update URL rules in your other services. Then switch the provider and the running server at one moment, because any mismatch between the `iss` claim and `issuer_url` gets every token from that provider refused.